**Q: Two things before I finish our routes. One internal MCP server has no login at all, and our OAuth authorization server is only reachable inside our network. How does a Claude Enterprise MCP tunnel handle these?**

Leave the server with no login out of your routes. A Claude Enterprise MCP tunnel should route only to MCP servers that require OAuth, plus their authorization server when sign-in needs it.

Your authorization server does need its own route. For OAuth sign-in through a tunnel, that server gets a route in either of two situations: it sits inside your network, or its source-IP allowlist blocks Anthropic. Yours matches the first. Its route follows the same rules as any other: a name of lowercase letters, digits, and hyphens, and a `scheme://host:port` URL without a path.